**Q: When did async tools come out for Claude, and can I use them in production or are they still in beta?**

Anthropic launched async tools on December 9, 2026. In the Messages API they were generally available from that date. They were also made available in Claude Managed Agents, but Managed Agents itself was in public beta at the time of the launch. So the answer depends on where you use them: through the Messages API you are using a generally available feature, while through Claude Managed Agents you were, as of that launch, using them inside a product in public beta. Async tools let Claude continue with other work while a tool call is still running.